A member of a Claude Team or Enterprise plan may find that some skills can't be fully deleted from their list. Removing those skills from the directory is something only an organization owner can do. The restriction covers the organization-wide skills, both centrally provisioned and colleague-published, that the Skills directory shows in its "Your organization" tab.